**The `oidc` block for Okta in Claude apps gateway**

The `oidc` block of `gateway.yaml` connects Claude apps gateway to an OpenID Connect identity provider. Anthropic's AWS example (working, but not a supported production deployment) configures it for Okta:

```yaml
oidc:
  issuer: https://example.okta.com
  client_id: 0oa1example2
  client_secret: ${OIDC_CLIENT_SECRET}
  allowed_email_domains: [example.com]
  userinfo_fallback: true
  scopes: [openid, profile, email, offline_access, groups]
```

`userinfo_fallback: true` makes the gateway fill in email and groups from `/userinfo`, since the Okta org authorization server leaves both out of its thin id_token. Groups arrive only if the `groups` scope is requested and the Okta app's groups claim filter allows them.